**Q: I've used MRPeasy for years and noticed something called mrpeasy-data inside its Claude plugin. I assumed that part only handles stock levels. Does it?**

Its scope is broader than stock. In the MRPeasy plugin from the Claude marketplace, mrpeasy-data is meant for any question, analysis or report that uses data from a connected MRPeasy account. Inventory, low stock and shortages are among the topics it names, and so are customer orders, manufacturing orders, purchase orders, costs, shipments and traceability. A report on manufacturing costs or a question about a shipment fits its purpose as well as a low-stock check does. The plugin's access to the MRPeasy manufacturing ERP is read-only and limited by your MRPeasy user rights.